A platform engineer at a game studio has served Claude Desktop its settings from a bootstrap server and never changed any usage-reporting option. She is migrating to the Enterprise Admin Console and wants the app to behave afterward exactly as it does today.

One default differs between the two setups. Claude Desktop's essential and non-essential telemetry are both off by default with a bootstrap server, and both are on with the console. If she sets nothing, the move turns them on.

To keep them off, she opens **Organization settings > Desktop 3P**, goes to the **Telemetry & updates** page, and turns on two switches:

* **Block essential telemetry**
* **Block nonessential telemetry**

This check is part of reviewing the settings that affect migration, which she should finish before users sign in.